Classifying a medical device involves two questions: which class and product code apply, and what criteria lie behind the classification. The Clinical Trial Protocol skill in Anthropic's anthropics/healthcare repository assigns a separate FDA resource to each in its table of device regulations and databases. For the criteria, it directs Claude to 21 CFR 860. For the class and code themselves, it directs Claude to the Product Classification Database.